Omar builds an internal tool that books Zoom calls for the recruiters at his firm. His server authenticates with Server-to-Server (S2S) OAuth, and his first draft puts the word `me` in the address where the host belongs.

That draft needs one change. The `build-zoom-rest-api-app` skill in the Zoom plugin (Anthropic's knowledge-work-plugins repository) states that with S2S OAuth the path must contain an explicit host user ID or email, and that `me` must not be used.

A meeting is created through the Zoom REST API with a POST and two headers, followed by a JSON body describing the meeting:

```
POST https://api.zoom.us/v2/users/HOST_USER_ID/meetings
Authorization: Bearer ACCESS_TOKEN
Content-Type: application/json
```

Omar replaces `HOST_USER_ID` with the user ID or email address of the recruiter who will host the call, and `ACCESS_TOKEN` with the token his server obtained.